Handling a task that has several steps, with an understanding of broader context, is what separates one class of AI coding software from basic code completion. Tools in this class can plan how to approach a job and then work through the implementation details, needing less hand-holding than earlier AI coding assistants. Anthropic calls them agentic coding tools and gives this description in "How to scale agentic coding across your engineering organization."